"Stop schedules and workflows" names a conditional part of the database restore for self-hosted Claude Managed Agents. It consists of pausing scheduled deployments and ending dynamic workflow runs that must not continue. The condition is the release on which the backup was taken. From 0.20.0 on, a backup can contain work that restarts immediately when a server starts, so the step applies. A backup made on any earlier release lets you skip it.